After a Claude API error that says "effort cannot change when thinking is disabled on this model", the choice depends on which setting matters more. To keep thinking off, whether the type is `"disabled"` or `"between_tools"`, leave effort at the level already in effect. To keep the new level, move to adaptive thinking: send `{"type": "adaptive"}` as `thinking`, or omit that parameter. The part of the request that caused the conflict, and that the first fix deletes, is the per-message effort change.